**Listing service accounts from Terraform**

To read a list of service accounts into a Terraform configuration, the Anthropic Terraform provider offers a data source whose results arrive in the read-only list `items`. That data source is named `anthropic_service_accounts`. The provider that contains it is public beta software, so breaking changes that require configuration updates may occur. `terraform init` installs it for any configuration that uses this address:

```hcl
source = "anthropics/anthropic"
```